Less than $0.10 is what a complete run should cost, by the estimate in the README for the end-to-end test suite of the Claude Agent SDK for Python. There is a cost at all because the tests send actual API calls to Claude, charged according to the user's Anthropic pricing plan. The README puts the typical number of API calls at 1-3 per test and says that simple prompts hold token usage down. The suite in question is the `e2e-tests/` directory of anthropics/claude-agent-sdk-python.